**Q: I'm new to OIDC. Where does the token come from when Claude Code runs in GitLab CI on Google Cloud's Agent Platform, and what is `aud`?**

GitLab creates the token for you. An OIDC token is the identity token that the job presents to Google Cloud. Add an `id_tokens:` block to the job, and GitLab mints the token and exposes it as `GITLAB_OIDC_TOKEN`:

```yaml
id_tokens:
  GITLAB_OIDC_TOKEN:
    aud: https://gitlab.example.com
```

`aud` is the audience. Set it to the audience value that you configured on the Workload Identity Pool provider in Google Cloud, for example your GitLab instance URL. Replace `https://gitlab.example.com` with that value. Claude Code for GitLab CI/CD is in beta, so details may evolve.